**Briefing: Why Pendo Chose Claude for Novus and Stayed with It**

**Subject.** Pendo's selection of Claude Managed Agents for Novus, its product that detects and fixes usability issues in applications. All claims come from Zain Lakhani, Pendo's Chief AI Officer, in a customer Q&A with Anthropic.

**How Claude entered consideration.** Pendo's first attempt used a different provider and a harness the company tried to build itself. The team then observed that none of its engineers used that provider for their own coding. This prompted a look at Claude Code, which led to Claude Managed Agents.

**A requirement that stood out.** Pendo gathers billions of data points daily, trillions in total, and has a very large tool set. The agent had to search for and route among more than 150 tools on its own, without Pendo defining every decision path. Other providers left Pendo to write that routing logic. Lakhani described the alternative this way: "With Claude, we gave it 150 tools and said, 'Here's what to call when.' It handled it."

**Evaluation method and result.** Pendo's evaluation sets do not rely on synthetic benchmarks. Real product managers review results line by line and mark each yes or no. Against that standard the agent had a 90%+ success rate. Lakhani regards the method as a much harder bar than a benchmark score, because the reviewers are the same people who would reject the output in production. He added that even naysayer PMs could not tell whether a human or the agent had done the work.

**Model policy at the time of the Q&A.** Every Pendo agent task used the most capable model, which Lakhani did not name. He said Pendo was "OK with burning token spend in exchange for intelligence" and would figure out optimization later.